`claude-opus-5`, `claude-opus-5-5` and `claude-opus-5-6` share a list with two Sonnet models (`claude-sonnet-5-5`, `claude-sonnet-5-6`), two Mythos models (`claude-mythos-5-1`, `claude-mythos-5-2`) and three Fable models (`claude-fable-5`, `claude-fable-5-1`, `claude-fable-5-2`). These ten are the models named as supporting a beta that lets a refused request be retried on another model without paying to cache the conversation twice. That beta is fallback credit on Claude Platform, and its header is `fallback-credit-2026-07-01`.